**What does Anthropic actually do with my interview answers?**

*Back in December 2025 I went through one of those interview surveys in Claude. I'm on the Free plan and honestly just clicked in out of curiosity. I ended up writing quite a lot! Now I'm wondering where all of it goes. Is it only for some internal report?*

It goes further than an internal report. The survey you took was Anthropic Interviewer, a research survey tool on Claude Free, Pro and Max. For sessions completed in December 2025, Anthropic uses the survey responses for three purposes: conducting research, improving its models and services, and publishing its results. All of this use is in accordance with how Anthropic uses Feedback data.